**Q: What exactly does `allowed_callers` with "direct" do on Claude's web search tool? I saw it in a colleague's config and couldn't tell why it was there.**

It switches off dynamic filtering. Dynamic filtering is the feature in `web_search_20260209` and later versions where Claude writes and runs code that trims search results before they reach the context window. It's available with Claude 4.6 and later models and Claude Mythos Preview.

The setting matters for data handling. Because `web_search_20260209` and later versions use dynamic filtering, they are by default not eligible for Legacy ZDR, EFS ZDR (ZDR stands for zero data retention) or HIPAA readiness. To turn the filtering off, put this on the `web_search` tool in the request:

```json
"allowed_callers": ["direct"]
```

The basic version, `web_search_20250305`, has no dynamic filtering.